**Q: I heard Grafana Labs got its Claude-based assistant into preview in less than two months. That sounds fast for a multi-agent product. Is it right?**

Yes, that matches the timeline in Anthropic's case study on Grafana Labs. The company built prototypes of Grafana Assistant, its Claude-powered multi-agent assistant for observability data, in under one week. It reached a full private preview in under eight weeks. The eight-week figure refers to a private preview specifically, and the case study's headline number reads "Under 8 weeks" from prototype to full private preview.